**Cheaper usage or justified usage: which plugin to install**

A Claude Code user who wants to lower costs is asking "where am I wasting tokens", and needs cache hit rates, expensive prompts and a list of optimizations; the plugin for that is `session-report`. Someone who must explain why the usage was worth paying for is asking "was this worth it", and needs to show what shipped, in which projects, against what spend; that calls for `receipts`. Both plugins draw on the same Claude Code transcripts.